**Empty `ports` and `methods` in a Claude Tag rule event**

*The `ccr_agent_proxy_rule_created` event for our new Claude Tag domain entry has nothing in `ports` or `methods`. That means the entry matches no traffic, doesn't it?*

It normally means the opposite. In the Activity Feed events `ccr_agent_proxy_rule_created` and `ccr_agent_proxy_rule_updated`, `ports` and `methods` hold the domain entry's ports and methods. `ports` is empty if the entry matches all ports, and `methods` is empty if it matches all methods.

One condition changes the reading. If your organization uses a customer-managed encryption key, or couldn't be checked for one, rule events keep their IDs but leave out details, and fields such as `hosts` and `methods` are empty whatever the change was. In that case, an empty `methods` field tells you nothing about the entry. The Claude Tag API is in beta for Claude Enterprise organizations only.